**Q: `AnthropicBedrock` errors out in CI but runs fine on my laptop. Same code, Python SDK 1.0, no region passed anywhere in it. Ideas?**

Check whether the CI environment has an AWS region configured. A likely explanation is that your laptop has one and the CI runner doesn't.

`AnthropicBedrock` is the Python SDK's client for Claude on Amazon Bedrock. Before v1.0, it defaulted to `us-east-1` when no AWS region was configured, which hid a missing setting. Version 1.0, released on August 20, 2026, ended that fallback and made the client raise an error in that situation.

Configure the region explicitly in every environment that runs the code. If your jobs were relying on the old default, `us-east-1` is the value that matches their earlier behavior.